The Natoma plugin's listing in the Claude marketplace includes five tools whose names refer to Atlassian or Jira:

- `atlassianUserInfo`
- `getJiraIssue`
- `editJiraIssue`
- `lookupJiraAccountId`
- `addCommentToJiraIssue`

These five come first among the 20 tools that the listing shows. One name mentions Atlassian and the other four mention Jira. All five are written in camel case, starting with a lowercase letter.